**The Console let me make a key, so I must have credit. Why do my requests fail?**

*I generated an Anthropic API key with no trouble at all and never paid anything. I figured that meant I was good to go, but my calls don't work.*

Being able to create a key tells you nothing about your credit. The Claude Console lets you create an API key with no credit on the account, but requests fail until you add some. Open the Billing page in the Console and check. If there is no credit, add it there and try your request again.

If you're on a Max, Ultra, or Team plan, monthly API credits are included, and you claim them by linking a Console organization to your plan.